When your own copy of a Claude organization's IP allowlist differs in text from what the beta Admin API returns, the cause may be normalization. A bare address such as `203.0.113.5` comes back as `203.0.113.5/32`. An entry sent as `2001:DB8:0:0::/48` comes back as `2001:db8::/48`, and `203.0.113.5/24` comes back as `203.0.113.0/24`. Turning the allowlist on or off has no effect on the list's version, and two lists with the same ranges always match on it. That version is the `ip_ranges_version` field.